**Classic ID or new ID after a claude.ai project upgrade: which one do I send to the project tag endpoints?**

Either ID is accepted, but they point at different projects. An upgrade archives the classic project and creates an upgraded project in the new projects experience with its own ID. New work runs in the upgraded project, so send the upgraded project's ID to tag that work.

The risk is that the old ID keeps working. A tag set with the classic ID after the upgrade stays on the classic project and doesn't reach the upgraded project. If your script stores classic IDs, update them after an upgrade. These endpoints are in beta, with the header `ce-project-tags-2026-10-09`.